How much of a moving company's quote assistant will break? Its lead developer wants a search list of call arguments before bumping the `anthropic` Python SDK from 0.x to 1.x.

Among request parameters, two groups break. First come the sampling arguments `temperature`, `top_p` and `top_k`. Passing one to `messages.create()`, `.stream()`, `.parse()`, their `beta.messages` counterparts or `beta.messages.tool_runner()` raises `TypeError`, and deleting it is the usual fix.

The second group is `output_format` given as a raw dict or TypedDict, which moves to `output_config={"format": {...}}`. A match like `output_format=Quote`, where `Quote` is a Pydantic model passed to `parse()`, `stream()`, `tool_runner()` or the non-beta `messages.count_tokens()`, stays untouched.

Searching for those four names finds both groups. The 1.x release has other breaking changes too, such as the removal of Text Completions, so the list covers request parameters only.